A sales-operations manager at a logistics firm has a note-taking program that runs on a Linux server and sits in on calls with customers. Most of those calls are hosted by the customers' own companies, and she wants to know whether the program can keep joining them as it always has.

The Meeting SDK Linux reference in the partner-built Zoom plugin, part of the anthropics/knowledge-work-plugins repository, answers this in its 2026 authentication update: "Beginning **March 2, 2026**, apps joining meetings outside their account must be authorized." Her customers' calls belong to other Zoom accounts, so her program falls under that rule from that date. She asks her developer to pick one of the listed methods: the App Privilege Token (OBF), which the reference recommends for bots, the ZAK Token (Zoom Access Key), or the On Behalf Token for specific use cases.